Priya has moved from contractor to full-time staff at a game studio. She can't recall whether her editor still uses her personal Claude login or the new company one, and she wants to check before changing anything.

In the Claude Code extension for VS Code, she types `/` in the prompt box of the chat panel and picks one of three entries:

- **Status** shows which account is signed in.
- **Switch account** opens the sign-in screen so she can sign in with another account.
- **Sign out** signs her out of her Anthropic account.

Signing out has a cost: saved MCP server logins and plugin secrets are lost as well. The menu differs for anyone on a third-party provider such as Amazon Bedrock. There, **Sign out** isn't shown, and in most cases **Switch account** isn't either.